**Briefing: the Zoom plugin's injection example for the Video SDK on Linux**

*What it covers.* A bot participant in a Zoom Video SDK session sometimes has to supply media of its own. The Zoom plugin for Claude calls this virtual audio/video, or injection, and recommends it for a bot that needs to send prerecorded or generated media into the session. Playing a clip recorded in advance is one such need, and producing audio or video programmatically is the other.

*Where it lives.* The example is written for Linux and sits in the GitHub repository `anthropics/knowledge-work-plugins` at this path:

```
partner-built/zoom-plugin/skills/video-sdk/linux/examples/virtual-audio-video.md
```

*The plugin around it.* According to its README, the partner-built Zoom plugin helps choose the right Zoom surface, shape implementations, debug failures and route into the right Zoom references without making the user read the whole doc tree first. One of its slash workflows, `/build-zoom-bot`, is for building bots, recorders and real-time meeting processors.

*Setup.* The `partner-built/zoom-plugin` directory is installed as a local Claude plugin. Its manifest is at `.claude-plugin/plugin.json`, and the bundled Zoom MCP connectors are defined in `.mcp.json`. Before the bundled MCP servers are used, bearer tokens have to be exported for the Zoom surfaces that Claude should use:

```bash
export ZOOM_MCP_ACCESS_TOKEN="your_zoom_user_oauth_access_token"
export ZOOM_DOCS_MCP_ACCESS_TOKEN="your_zoom_docs_mcp_access_token"
export ZOOM_WHITEBOARD_MCP_ACCESS_TOKEN="your_zoom_user_oauth_access_token"
```